# Troubleshooting: `Bootstrap skill failed to load` in Claude for Microsoft 365

When Claude for Microsoft 365 runs through a third-party platform, a bootstrap endpoint can return a `skills` array of admin-provisioned skills. For each skill that fails to load, the add-in sends the warning record `Bootstrap skill failed to load` to your OpenTelemetry collector. The record doesn't name the skill, so start from its `reason` field.

**The download went wrong**

- `TimeoutError` or `AbortError`: the download ran past 15 seconds.
- `http_error`: the server hosting the file answered with an error status. Read the status in `http_status`.
- `TypeError`: usually the browser handed the add-in nothing, or an incomplete response. Check whether the network blocks the host, whether CORS headers are missing, and whether the server redirects.
- `url_refused`: the entry's `url` isn't a valid HTTPS URL.

**The file is unusable**

Here "file" means either the download or the decoded bytes of the entry's inline `content`.

- `invalid zip`: the file begins like a zip file, but the add-in can't read it as one.
- `no SKILL.md`: the file is empty, or it is a zip file with a missing or empty `SKILL.md`. The add-in checks the top of the zip file, or one folder that contains everything in it.

**The entry is faulty, or something else failed**

- `spec has neither content nor url`: both fields are absent or empty.
- `other_error`: the failure matches no other value. One example is `content` that isn't valid base64. The error's name is in `exception.type`.

To see which skills are affected, select the + button at the bottom of the chat pane and then Skills. A note names up to three failed skills, leaving out any that still have a copy from an earlier load.